# Claude Sonnet 5 at a Glance

Claude Sonnet 5 is an Anthropic model released on June 30, 2026, and addressed on the Claude API by the model ID `claude-sonnet-5`. Its lifecycle status is Active (legacy). The label has two parts: the model remains available, but a newer model has taken over as the current Sonnet. Retirement will come no sooner than June 30, 2027.

The model accepts text and images and replies in text. Its context window is 1M tokens. On the synchronous Messages API, a response can run to at most 128K tokens.

Tokens are not words, so the window size needs translating. With the current tokenizer, which Anthropic introduced with Claude Opus 4.7, 1M tokens corresponds to roughly 555k words, or about 2.5M Unicode characters. Models that came before that tokenizer fit around 750k words into the same 1M tokens, so word-based estimates made for those older models overstate how much text fits under the current tokenizer.

Two dates describe what Claude Sonnet 5 knows, and they coincide. The training data cutoff is January 2026, and the reliable knowledge cutoff is January 2026 as well. The second term names the date through which a model's knowledge is most extensive and most reliable.

Base pricing is quoted per million tokens (MTok): input costs $2 / MTok and output costs $10 / MTok. Work submitted through the Batch API is billed at half those rates, for input and output alike.